A warehouse software team writes in C# and wants Claude to start a slow stock reconciliation, keep answering quick lookups, and report when the job is done. One developer plans to learn the pattern on her laptop first and asks what to install.

The pattern is an async tool loop: a program that calls the Claude Messages API directly and runs a slow tool in the background. Anthropic's tutorial for it has three prerequisites. She needs the latest version of the SDK. She needs a credential that the SDK can find, and on her own computer she can get one by signing in with the CLI. Because she is following the C# version of the program, she also needs .NET 9 or later. That last requirement applies to the C# program only, so a colleague following the Python version needs just the latest SDK and a credential.